To keep replies cheap, a hotel booking chatbot on Claude Opus 5 turns the model's reasoning off with `thinking: {type: "disabled"}`. After the model ID changes to `claude-fable-5-2`, each Messages API request fails with a 400 error.

On Claude Fable 5.2, adaptive thinking is always on: the model decides when and how much to think. The disabled setting is rejected at any effort level, so the developer deletes it. Token spend is then controlled with the effort parameter, which sets how deeply the model thinks. A lower level is the replacement for switching thinking off.

Two follow-up edits matter. `max_tokens` covers thinking plus response text, so the chatbot's value needs revisiting. And since `thinking` blocks come first, code that reads `content[0].text` should pick content blocks by their `type`.